**`async_tools` and `evaluated_permission`: SDK spellings**

`async_tools` is the Claude Managed Agents (beta) session field that lets an agent work while its tool calls run. `evaluated_permission` is the field on a tool call event whose value `ask` means that the client must confirm the call. Four SDK languages spell the two fields differently:

| Field | Java, PHP | C#, Go |
| --- | --- | --- |
| `async_tools` | `asyncTools` | `AsyncTools` |
| `evaluated_permission` | `evaluatedPermission` | `EvaluatedPermission` |

The Python SDK passes the session field in its underscore form, as `async_tools={"type": "enabled"}`.